The sample CLAUDE.md in Anthropic's November 2025 guide to Claude Code context files is a Markdown file written for a made-up API project. It illustrates one way to organize the project context that Claude Code loads, using these six headings:

```
# Project Context
## About This Project
## Key Directories
## Standards
## Common Commands
## Notes
```

The guide offers it as an example of what a repository might contain, and it states that no format is required.